Before a Claude Enterprise team gets unified Claude, which brings chat and Claude Cowork together, an admin can capture a starting picture to set later numbers against. Current spend, requests, tokens, and models come from the spend report. Daily conversations, file uploads, artifacts created, and connector use come from activity data in the Analytics API, which only the Primary Owner turns on. The kinds of output the team produces and their spend come from a smart report run on chat, an off-by-default feature not designed for judging individual performance or making employment decisions.